Sampling, log and progress notifications, and roots are three features of the Model Context Protocol (MCP) that Claude Academy teaches together. A learner takes them in pairs: the lesson on a feature comes first, and its walkthrough comes directly after. The roots lesson, for example, leads into "Roots walkthrough", and the notifications lesson leads into "Notifications walkthrough". All three pairs sit in the course "Model Context Protocol: Advanced Topics", in the part titled "Core MCP features".